**Q: I'm moving from mouse samples to human ones. I assume the QC gene prefixes stay the same, and that everything starting with HB counts as hemoglobin?**

Both assumptions are mistaken. According to the scverse QC guidelines in the single-cell-rna-qc skill of Anthropic's bio-research plugin, human (Homo sapiens) gene patterns are uppercase. Mitochondrial genes match `MT-*`, as in `MT-ND1` and `MT-CO1`, where mouse uses lowercase `mt-*`. Ribosomal genes match `RPL*` and `RPS*`, all uppercase, where mouse uses `Rpl*` and `Rps*`. Hemoglobin genes match `HB*`, with one named exclusion: `HBP1` starts with those letters but is left out of the hemoglobin group. The mouse patterns make the matching exclusion for `Hbp1`.